The cold-start-interview skill of the privacy-legal plugin, in Anthropic's claude-for-legal repository, tells Claude to show the user a summary once the practice profile has been written. The suggested wording singles out the playbook for data processing agreements (DPAs): "Here's what I heard. The DPA playbook is the part to check hardest — did I get your positions right?" The user is thereby asked to confirm that their positions were captured correctly.